Google Cloud is one of the organizations that train people with Yoodli, a platform for AI sales roleplays that runs on Claude. Anthropic's Yoodli case study reports that Google Cloud used it to certify over 15,000 partner reps globally. The case study describes this as scaling a program that would have been extremely difficult with traditional coaching alone.